A consulting firm has wrapped up a joint project, and Aryeh Mwale needs to cut the project's Slack workspace loose from the firm's Claude organization for good.

In Claude Tag, Claude's Slack integration, this is revoking the pairing, the link between a Slack workspace and a Claude organization. Aryeh goes to **Claude's access > Channels > Slack**, finds **Connected workspaces** on the **General** tab, and clicks **Disconnect** on the workspace's row. He types the workspace's name to confirm, then clicks **Disconnect** again.

Confirming makes Anthropic delete that workspace's Claude data, and the deletion can't be undone.

If **Enable Claude Tag in Slack** happens to be off, the same list of workspaces appears under **Claude Tag in Slack** in Claude Tag admin settings.